**Briefing: what `claude-lock.json` does in the claude-quickstarts webhook-demo**

*Subject.* `claude-lock.json` is the lockfile that the `ant` CLI writes when you run `ant apply`. This briefing covers its role in `managed-agents/self-hosted-sandboxes/webhook-demo/`, a directory of the anthropics/claude-quickstarts repository that declares a demo agent and a self-hosted environment.

*How it gets filled.* With `ant` 2.0 or later, running `ant apply .` in `webhook-demo/` displays a plan. After you approve, it creates the agent and the environment, and their IDs go into `claude-lock.json`.

*What it remembers.* The lockfile links the files in the directory to the resources they became. For that reason, editing the agent's file and running `ant apply .` again publishes a new version of the same agent.

*Whether to commit it.* The claude-quickstarts repository ignores `claude-lock.json`, since every reader creates their own resources. For a project of your own, the webhook-demo README gives the opposite advice: commit it.

*Where `ant apply` looks for it.* The command finds a lockfile in any directory above the one it runs from. Running `ant apply` from the parent directory, `self-hosted-sandboxes/`, would leave `claude-lock.json` there. Every demo below that directory would then record its IDs in the parent's lockfile, a place where the demo's own `start.sh` script does not look.